While reviewing a pull request, Daniel sees that a colleague listed who may call a file-editing tool and wrote the bare word `"code_execution"`. He wants to check that string before approving the change.

The field in question is `allowed_callers`, an optional array on tool definitions in Claude's beta Messages API. On the computer use tool `computer_20251124` and on the text editor tools `text_editor_20250124` and `text_editor_20250429`, it accepts four strings: `"direct"`, `"code_execution_20250825"`, `"code_execution_20260120"` and `"code_execution_20260521"`. The undated `"code_execution"` is not among them, since each code execution value ends in a date. Daniel asks for a corrected JSON definition that uses listed values:

```json
{
  "type": "text_editor_20250429",
  "name": "str_replace_based_edit_tool",
  "allowed_callers": ["direct", "code_execution_20260521"]
}
```

Because the array is optional on all three tool versions, a definition without it is also valid.